While writing a thin HTTP wrapper for a veterinary software startup, Ines needs to decide which request headers her function for looking up one skill should expose, and whether callers must always fill them in.

For the Claude API's Get Skill endpoint (`GET /v1/skills/{skill_id}`), two headers are listed, and both are optional strings: `anthropic-version` and `anthropic-workspace-id`. Her wrapper can therefore accept each as an optional argument.

The example requests show how they appear in practice. Every one of them, on the Claude API, Claude Platform on AWS, Google Cloud (Anthropic managed) and Microsoft Foundry, sends `anthropic-version: 2026-10-21`. Only the Claude Platform on AWS example sends the workspace header:

```bash
-H "anthropic-workspace-id: $ANTHROPIC_AWS_WORKSPACE_ID"
```

Authentication is handled separately; on `api.anthropic.com` the example uses `Authorization: Bearer $ANTHROPIC_API_KEY`.